Custom tool search is an exception to async tools on the Claude Messages API. Its result contains `tool_reference` blocks, and a call with that kind of result can't be async, so it must not get a running result (a `tool_result` with `status: "running"`). The application lets the tool finish and then sends one final result for the call. That result holds the `tool_reference` blocks and nothing else.